The team behind a chemistry tutoring app is choosing between Claude models. Their app resends refused questions to a second model, and they want to avoid paying a full cache write for a long prompt that was just read from the cache. Before they commit, they need to know which models allow this.

The Claude Platform feature is fallback credit, a beta enabled with the header `fallback-credit-2026-07-01`. A retry that redeems the refusal's token is credited for the part that the first model read from its cache. These models are supported:

- `claude-fable-5-2`, `claude-fable-5-1` and `claude-fable-5`
- `claude-mythos-5-2` and `claude-mythos-5-1`
- `claude-opus-5-6`, `claude-opus-5-5` and `claude-opus-5`
- `claude-sonnet-5-6` and `claude-sonnet-5-5`

The retry must also go to a model that is a permitted fallback model for that particular refusal.